`x-mcp-header` is a JSON Schema extension keyword that SEP-2243 (created 2026-02-04) introduced for mirroring MCP tool parameters into HTTP headers on the Streamable HTTP transport. Adding it to a tool schema does not break existing schema validation. JSON Schema validators ignore unknown keywords by default, and tools that don't understand the extension simply skip it. Its `x-` prefix follows an established pattern for extension keywords that is widely used in ecosystems like OpenAPI. SEP-2243 is a Final record of the accepted design; later changes appear in the current specification.